The tiered token-bucket pattern for authless MCP servers, described in the abuse-protection reference of the `build-mcp-app` skill in Anthropic's `mcp-server-dev` plugin, handles a request in three steps. The server matches `req.ip` against Anthropic's CIDRs, the IP ranges that claude.ai traffic comes from:

```ts
const ANTHROPIC_CIDRS = ["160.79.104.0/21", "153.61.216.0/21", "2607:6bc0::/48"];
```

It then picks a bucket, either the shared `"anthropic"` one or a per-address `"ip:<addr>"` one. When the chosen bucket is exhausted, the server answers with HTTP 429 and a `Retry-After` header.